Troubleshooting Claude API server-side fallback (beta), which retries safety classifier refusals on another model, covers three kinds of problem. A request may not fall back, for example when it lacks `fallbacks` or the refusal is in an excluded category. A response may come from an unexpected model; with `"default"`, the refusal's category selects the model through routing that Anthropic sets and can change. The `fallbacks` field itself may cause errors, such as a 400 for a list outside 1–3 entries or for an entry key other than `model`, `max_tokens`, `thinking`, `output_config` and `speed`.